Far more people getting the chance to build their own software is the expected result of a shift in which builders work with specs and diagrams of what they want a product to be, and English can serve as the source of truth for how software gets made. This is a prediction, and its author said the field is approaching that point pretty quickly. It was made in a Q&A with Anthropic by Scott Wu, CEO of Cognition, the company behind the AI software engineer Devin.